# Questions and answers: helper requests and usage events in Claude for Outlook

Claude for Outlook is one of the Claude for M365 add-ins. Besides chat messages, it sends helper requests, which are extra calls to the same model endpoint, and usage events, which go to Anthropic's server at `pivot.claude.ai`.

**Which helper requests are specific to Outlook?**
There are three kinds. One rewrites a passage the user selects in a draft. Another learns the user's writing style from recent sent mail, each time the user agrees to it. The third learns draft preferences from the user's edits to drafts, and it runs only while learning draft preferences is on. Word and PowerPoint have different helpers that check how a document or slide looks after an edit, and Word also checks Claude's reasoning before it edits legal language.

**Do usage events say which Outlook app is running?**
Most of them name it.

**How much browser detail do they include?**
The browser's family, such as Edge, and its major version appear when one of the add-in's databases is created, opens slowly, opens without its tables, or refuses to open, and when a page stops using one until the page reloads. A failed read, save, or delete of saved chat history reports the family. These events keep nothing more of the user agent.

**Does a chat history failure report storage use?**
It does when the browser reports its storage estimate. The event then has two unrounded byte counts: the amount the add-in has stored in the browser and the most it may store.

**What does being signed in to Office add?**
Events gain the Entra ID tenant ID, the email domain, and the unsalted hash that chat history is keyed to. Someone who knows the user's Entra ID object ID can match that hash.